Giving a session a display title and changing the title of an existing session are separate operations in the TypeScript Agent SDK. To change one that already exists, call `renameSession()`. To supply a display title along with a query, use the `title` option. Passing `title` while resuming with `resume` or `continue` loses to the persisted title of the resumed session.

```typescript
// The resumed session's persisted title wins over this value
const options = { resume: sessionId, title: "New name" };
```